**Q: I'm new to the employment-legal plugin from Anthropic's claude-for-legal repo. When I run `/termination-review`, where does it get my company's practices, and what does it do next?**

The termination-review skill tells Claude to begin by loading the plugin's configuration file:

```
~/.claude/plugins/config/claude-for-legal/employment-legal/CLAUDE.md
```

That file supplies the termination review triggers, the high-risk flags, your severance practice and the jurisdiction rules. With that context loaded, Claude is instructed to walk the checklist and check every high-risk flag, meaning each warning sign that a termination could lead to a legal claim. The instructions then call for determining final pay timing for the jurisdiction where the employee works, and for handling severance and release if those apply.